**IP Allowlist details objects that hold only `error_code`**

`ip_allowlist_busy`, `ip_allowlist_cannot_remove_last_range`, `ip_allowlist_changes_disabled` and `ip_allowlist_version_mismatch` are four errors in the Claude API's beta IP Allowlist reference whose details objects contain the `error_code` field and nothing else.

```
BetaIPAllowlistBusyErrorDetails
  error_code: "ip_allowlist_busy"
BetaIPAllowlistCannotRemoveLastRangeErrorDetails
  error_code: "ip_allowlist_cannot_remove_last_range"
BetaIPAllowlistChangesDisabledErrorDetails
  error_code: "ip_allowlist_changes_disabled"
BetaIPAllowlistVersionMismatchErrorDetails
  error_code: "ip_allowlist_version_mismatch"
```

Other errors in the same reference carry extra fields, such as `max_ranges` in the details of `ip_allowlist_too_many_ranges`.